A school district administrator registered an app in Entra by hand so that teachers could reach their mail from Claude. The first test sign-in stops at `AADSTS50011`, a redirect mismatch, although he remembers typing `http://localhost` somewhere.

For the local Microsoft 365 connector in Claude Desktop on 3P, the error message names the redirect URI at fault. It is `http://localhost` for browser sign-in, or the platform's broker redirect URI when sign-in goes through the OS identity broker. On the local-mode app registration, the Entra app dedicated to this connector, that URI is missing, was entered with a different value, or was added under *Web* instead of *Mobile and desktop applications*. He opens the registration and adds or corrects the URI under *Mobile and desktop applications*.